Priya, a backend developer at a logistics firm, has the URL for changing a teammate's standing in a Workspace worked out, with both IDs in place. The question left is how to say what the teammate should become. Her first draft tacked `?role=developer` onto the end of the URL.

With the Claude API's beta Update Workspace Member endpoint, the new role belongs in the request body. The body parameter is `workspace_role`, its type is `BetaWorkspaceRole`, and its value is the new workspace role for the User named in the path. Priya removes the query string and sends this JSON in her POST to `/v1/organizations/workspaces/{workspace_id}/members/{user_id}`:

```json
{
  "workspace_role": "workspace_developer"
}
```

The two path parameters say who and where, and `workspace_role` says which role that User gets.